Seven bracketed labels mark the category at the start of a feedback summary for the TRES Finance plugin for Claude Code: `[Bug]`, `[Feature]`, `[Improvement]`, `[New Skill]`, `[MCP Issue]`, `[Praise]` and `[Feedback]`. One of them is placed in front of a concise summary limited to 80 characters. The result is the `headline` argument that the `tres-request-skill-update` skill has Claude send to the TRES MCP tool `save_ai_conversation_feedback`.